An organization that already has 32 webhook endpoints and tries to add a 33rd with `POST /v1/organizations/webhooks` receives a `400` error. The number 32 is the cap on organization webhook endpoints, a Claude API beta feature, and it is counted per organization. One endpoint can list several event types in its `enabled_events`, so separate event types need not each use up an endpoint.